App-side setup for App Attest with the Claude API consists of two changes to an iOS or macOS project. In Xcode, the developer adds the **App Attest** capability to the app target under **Signing & Capabilities**. In the Swift code, the developer passes a client ID to `.appAttest(clientID:)`. That ID belongs to the app integration, the app's registration in the Claude Console; it has the form `clid_...` and is copied from the integration's **Overview** tab. Apps use App Attest through the Claude for Foundation Models package, which is in beta, requires the OS 27 betas, and might see API changes.